The Microsoft 365 license and the organization's third-party app policies are two things to check when sign-in to Claude's Microsoft 365 connector fails with a work or school account. Confirm that your license is active, and review the policies your organization has for third-party apps. These checks come in addition to confirming that you chose **Work or school account**, the option that accepts this kind of account.